**Q: Is there wording that makes Claude Opus 4.6 more decisive, or is a parameter my only option?**

Both routes exist. Claude Opus 4.6 sometimes thinks extensively, which can inflate thinking tokens and slow responses. Lowering `effort` reduces overall thinking and token usage. Explicit instructions that constrain reasoning are the other remedy, such as:

```text
When you're deciding how to approach a problem, choose an approach and commit to it.
Avoid revisiting decisions unless you encounter new information that directly
contradicts your reasoning. If you're weighing two approaches, pick one and see it
through. You can always course-correct later if the chosen approach fails.
```

This wording still lets Claude change direction, either on directly contradicting information or after the chosen approach fails.